**Batch API for full eval runs**

The Batch API runs Claude requests for half the usual price for input and output tokens, and you collect the answers later, usually within the hour. That suits the full eval suite, meaning every test case you have along with its expected answer. Run the full suite each time the prompt or the model changes, and send it through the Batch API as a single batch.